**Questions and answers: does the 10x Genomics integration for Claude fit your lab?**

*What does it change about single cell work?*
Researchers create and manage single cell genomics analysis workflows by conversing with Claude in the Claude Desktop App, where the integration is a desktop extension. Single cell and spatial analysis becomes a conversational workflow, which serves biologists analyzing their own sequencing data as well as core labs running batches.

*Which people is it designed for?*
Computational biologists use it to streamline cloud-based analysis of single cell genomics data. Bioinformaticians who process multiple samples use it for efficient batch processing. Research scientists who generate single cell data get an intuitive interface for running standard pipelines. Core facility managers use it to manage numerous analyses for multiple research groups.

*What happens to a request typed into the conversation?*
The integration translates it into actions on the 10x Cloud Analysis platform. Gene expression, cell multiplexing and CRISPR screening analyses are the workflows that it streamlines.

*What do people commonly ask it to do?*
Five use cases are common: setting up a Cell Ranger count analysis, setting up a Cell Ranger multi analysis with multiplexing, batch processing multiple samples, monitoring and downloading analysis results, and interpreting QC metrics and results.

*Where can a new user find example prompts?*
Sample prompts and prompting best practices are in the 10x Genomics MCP Server Documentation, which also covers access to the integration in more detail.